**Decision guide: access and scope in the Claude Code 2.1.275 changelog**

Each case below pairs a need with the change in the Claude Code 2.1.275 changelog that addresses it.

**A Claude Tag access bundle should apply beyond member-only channels.** An access bundle is configured in Claude Tag settings and has a Credentials tab. Use its new attach conditions: an Owner can let the bundle also apply in channels with guests or in Slack Connect channels.

**The bundle needs AWS or Google Cloud credentials.** Open its Credentials tab in Claude Tag admin settings. Presets were added for Amazon CloudWatch, CloudWatch Logs, Amazon SNS, Google Cloud Monitoring and Cloud Logging.

**The bundle needs Datadog.** Presets now exist for the US3, AP1, AP2 and US1-FED sites. Plan around one limit: a new Datadog connection reaches only Datadog's read and query API routes.

**You need to know who can see an artifact.** Read the Artifact tool's publish or read result, which states who can open the page and what the owner's Share menu offers. Where you hold edit access to a shared artifact, the tool's guidance has Claude update it in place and not publish a separate copy. A first publish asks for a one-word tab icon instead of an emoji favicon.

**`browser_batch` returned "Permission denied" after a redirect.** Version 2.1.275 fixed this for Claude in Chrome in auto mode. Calls that the classifier has approved now skip the extension's per-site check, matching what bypass mode does.